**Q: Can I get a formal FTO opinion out of Anthropic's ip-legal plugin if I give it enough technical detail?**

No. The `/ip-legal:fto-triage` skill in the claude-for-legal repository says it does not issue a freedom-to-operate (FTO) opinion, "Ever," and calls this the loudest guardrail in the plugin.

By the skill's own description, a formal FTO opinion requires a comprehensive search, full claim construction, and element-by-element infringement analysis by registered patent counsel. The triage is only a structured first look at potentially blocking patents. It never concludes that a product is clear to launch, and a "no obvious blocking patents" result means only that the triage didn't find one.